Tired of a score that won't budge, the author of a Claude-powered knitting-pattern checker plans to open five failing cases, glance at the final answers and guess what is wrong with the rest.

The `/claude-api hillclimb` workflow, which tunes an app round by round against a fixed eval, handles a stall more thoroughly. Root-cause categorization covers every remaining failure in the train split, the cases that are read while iterating. The job goes to a freshly spawned analyzer subagent, kept under the same isolation as the analyzer used in the regular per-round analysis step. That subagent reads each transcript far enough to tell which cause applies: an artifact gap, grader disagreement, a harness or infrastructure fault, a structural problem, or variance. A glance at final answers would not show, for example, whether the model searched for a missing fact or hit exhausted retries.